**Q: Notes are full of things nobody should bill for at that visit. What does the procedure-coding skill in Anthropic's healthcare repository leave out?**

When Claude lists the billable services for an encounter, the procedure-coding skill in anthropics/healthcare tells it to leave three kinds of items off:

- Services that were planned but not performed
- Results referenced from a prior date
- Items already bundled into a procedure's global package

For example, an imaging study that appears only as a future order stays off the list, as does a lab result quoted from an earlier visit. The list is limited to distinct billable services performed at this encounter.